Harvest week is when a vineyard-management product needs its scheduling agent most. Its operator wants new sessions to keep starting even if the service that stores container images goes down for a while.

By default, sandbox pods in self-hosted Claude Managed Agents on Kubernetes can't start while your registry is down. Setting `image.pullPolicy` to `IfNotPresent` in `cma-values.yaml` lets them use images that are already on the nodes:

```yaml
image:
  registry: us-docker.pkg.dev/my-project/cma
  pullPolicy: IfNotPresent
```

The policy comes with one rule: never reuse a tag. Suppose the operator rebuilds `cma-sandbox` and pushes it under a tag the nodes already hold. Those nodes keep running the old image, and the rebuild never reaches the sessions that run on them.